Async tools, enabled on a Claude Managed Agents (beta) scheduled deployment by setting `async_tools` to `{"type": "enabled"}`, have their own failure mode. If the session for a given run can't use them, that deployment run fails with `session_creation_rejected_error`. The deployment is not paused, so its cron schedule keeps firing. When the same failure recurs, update the deployment and set `async_tools` to `{"type": "disabled"}` to turn them off.